**Making an MCP server launchable with npx**

For a host to start a TypeScript MCP (Model Context Protocol) server with one command, two settings work together, according to the SDK v2 guide in Anthropic's mcp-builder skill. The command, with the service name filled in, is:

```bash
npx -y {service}-mcp-server
```

The first setting is the line `#!/usr/bin/env node`, placed at the top of `src/index.ts`. The second is in package.json, where `"{service}-mcp-server"` is pointed at `dist/index.js` through the `bin` entry.